A travel booking company runs a Claude-powered itinerary app and also has Claude answering staff questions in Slack. Its platform team would like one Terraform project for both and assumes a single provider block will reach everything.

The two sides live in different organizations. A Claude Console organization is separate from a Claude Enterprise organization, and Claude Tag, the Slack feature, is managed through a beta API available only to Claude Enterprise organizations.

The Anthropic Terraform provider handles this with its multiple identities: the team writes one provider block for each organization. The block for the Claude Enterprise organization takes that organization's ID in `organization_id` and needs an Enterprise Admin API key belonging to it. The Claude Console organization gets a second block of its own.